Every ten minutes, a sailing-trip planner shrinks its chat history on a timer. Quiet sessions get condensed with almost nothing in them, while busy ones pile up tide tables between ticks.

Conversation size makes a better trigger than the clock. With on-demand compaction, a beta feature of the Claude API (header `compact-2026-09-04`), the application asks for a summary with the `compaction` parameter after any completed turn it likes, so the code chooses the moment. To estimate the next request, add `input_tokens` and `output_tokens` from the last response's `usage`, since the reply is sent back too. Compare the sum with a limit of the developer's choosing, set below the model's context window. In Python:

```python
conversation_tokens = response.usage.input_tokens + response.usage.output_tokens
should_compact = conversation_tokens > COMPACT_AT_TOKENS
```

If the app uses prompt caching, `cache_read_input_tokens` and `cache_creation_input_tokens` belong in the sum as well.